An admin who creates or links an organization at https://portal.anthropic.com, the Verification Portal, is usually also confirming that it doesn't process protected health information (PHI). The confirmation matters on Claude Platform because accepting the terms grants access solely to organizations of that kind, whether or not the company has signed a Business Associate Agreement (BAA) with Anthropic. The access in question is to Enterprise Frontier Safeguards (EFS), now in beta.